Developers can keep tapping through an app in Claude Desktop's iOS Simulator pane even after Claude has been cut off from controlling or capturing the simulated devices. An administrator gets that split with one managed setting for Claude Code in Desktop. A quoted `"true"` has no effect, so the unquoted JSON boolean is required on `disableMobileSimulatorTools`:

```json
{ "disableMobileSimulatorTools": true }
```